A property-management firm keeps its tenant portal in PHP and wants Claude to sort maintenance requests into plumbing, electrical and general repairs. The firm buys its cloud services from Microsoft and has access to Claude through Microsoft Foundry. The developer has used the Anthropic PHP SDK before on Google Cloud and starts typing `fromEnvironment()` out of habit.

For Microsoft Foundry, the PHP SDK provides `Anthropic\Foundry\Client`, and the way to create it is the static method `::withCredentials()`, written as `Anthropic\Foundry\Client::withCredentials()` with the firm's credentials.

Construction differs from one platform client to the next. `Anthropic\Vertex\Client`, for Claude Models on Google Cloud (Google managed), uses `::fromEnvironment()`. `Anthropic\Bedrock\Client` offers both `::fromEnvironment()` and `::withCredentials()`. For the tenant portal on Foundry, the developer switches to `::withCredentials()`.